**Q: I've built plenty of web media features but haven't touched the Zoom Probe SDK. How does the Diagnostic Page Pattern example test the camera, and is there a gotcha?**

The example, from the probe-sdk skill of the Zoom plugin in Anthropic's knowledge-work-plugins repository, tests video with `prober.diagnoseVideo`. Here `prober` is a `Prober` instance imported from `@zoom/probesdk`:

```javascript
const videoResult = await prober.diagnoseVideo(
  { video: { deviceId: cameraId } },
  { rendererType: 2, target: videoCanvas }
);
```

The first argument names the camera by its device ID. The second sets `rendererType` to 2 and sets `target` to `videoCanvas`, the parameter passed into the example's `runDeviceChecks(videoCanvas)` function.

The gotcha appears in the example's notes, which warn that "`rendererType` target requirements must match chosen renderer." If you choose a different renderer, check that the target you pass meets that renderer's requirements.